**We're organising an event next quarter. I assume Kowalah's campaign-planning skill is the right one to use?**

No. The description of `campaign-planning` in the Kowalah plugin's Claude marketplace listing says the skill is not for events, and it points to `event-programme` for those. What `campaign-planning` does handle is planning a campaign that moves pipeline. It works through who the campaign is for, what it says, which channels it uses, what it costs, who does what, and how you will know it worked.